An application token is what you carry from AWS to Anthropic when you use the console to request zero data retention (ZDR) for your customers on Amazon Bedrock. The Anthropic Verification Portal prompts for it, and you paste it in and click **Continue**. You obtain it beforehand through this sequence of buttons: **Request access**, then **Generate token**, then, after copying the token, **Continue to Anthropic**. The sequence begins on the **Zero Data Retention for Platforms** card under **Trusted access programs** in the Amazon Bedrock console.